A formulation scientist handed a set of tiny designed proteins asks for the cut-off that says which could become a medicine. According to Binder Gauntlet's back-tests page, in Anthropic's life-sciences repository, there is no validated computational developability rule set for de novo miniproteins. Antibody rule sets, such as the Therapeutic Antibody Profiler and clinical-stage assay panels, are calibrated on IgGs and do not transfer to 6–13 kDa helical bundles. What a reviewer can do is compute the descriptors that a developability group looks at first, for the designs and for small proteins given to patients, and read one against the other. The page supplies a public reference panel with computed ranges. Part B of the `binder-gauntlet` skill (its Principle 4) computes the same descriptors for a user's designs and reports them beside the panel. Nothing in the panel is a pass line.